**Sealed Safety Data retention on Claude Platform**

*Claude Platform, EFS enabled, our own bucket. How many days does Sealed Safety Data stick around?*

Up to 28 days, measured from when you send the request. That is the retention period that Enterprise Frontier Safeguards (EFS, currently in beta) applies on Claude Platform to Sealed Safety Data in customer-owned storage, meaning a bucket in your own cloud account. Sealed Safety Data is the copy of prompts, responses, and model reasoning that is encrypted in Anthropic's format; your team can't read it, even in storage you own. Note the wording "up to": 28 days is the upper limit of the retention period. The figure describes Sealed Safety Data specifically, which is a separate category from the readable Transcripts.